**Is there a way to give Claude current Claude API and SDK docs while it helps me code? Do I need to install something in Claude Code?**

Use the Claude API skill, an open-source Agent Skill published by Anthropic. (An Agent Skill is a package of instructions and resources that Claude draws on when relevant.) It supplies Claude with up-to-date API reference material, SDK documentation, and best practices covering eight programming languages. In Claude Code there's nothing extra to install, since the skill comes bundled. You can also install it from Anthropic's skills repository at github.com/anthropics/skills. It's distinct from the pre-built document Skills for PowerPoint, Excel, Word, and PDF, which Claude Code doesn't offer.